A summary that doesn't stream, the kind produced for Claude Opus 5.6 and Claude Sonnet 5.6 on the Claude API, is delivered only when a thinking block's reasoning has ended. Interrupted reasoning never reaches that point. A refusal, an error, or a limit such as `max_tokens` that cuts the reasoning off leaves the block with no summary at all. The outcome is identical for streaming requests and non-streaming ones.